`cache_control`, the cache marker on the Claude API, has specific placement rules for a tool defined by value under the `inline-tools-2026-09-15` beta. Such a tool is sent as a `tool_addition` block in a `role: "system"` message, with its full entry inside `definition`. The marker goes either on the block or in the definition, but not in both. It never goes on a deferred definition, that is, one that sets `defer_loading: true`.